**New to streaming here. My Claude API stream sent back an `overloaded_error` event. If I'd made a regular request without streaming, what HTTP status would that have been?**

It would normally be 529. A reference answer in the evaluation set of the Claude Cookbook guide "Retrieval augmented generation" (July 2, 2024) says that an `overloaded_error` event in a Claude API stream normally corresponds to HTTP status code 529 in a non-streaming context. The same evaluation set ties this error to periods of high usage. When you stream, the condition reaches you as an event named `overloaded_error`, and when you don't stream, 529 is the status code to look for.